Stale config after a Claude for Office manifest update has two possible sources, which the claude-for-msft-365-install `debug` command describes as "two caches, two clocks." The service layer runs from M365 Admin Center through Exchange Online to the client; it takes up to 72 hours for updates and 24 hours for fresh deploys, and is cleared by waiting or by redeploying with a fresh `<Id>`. The client layer is the Office app's Wef folder on each machine. It lasts until the app restarts, sometimes longer, and is cleared by removing the cached manifests.